Trusting an organization is the fallback in Claude Managed Agents (beta) for a Claude API call that can't be moved out of a sandbox. Once the credential's owner is on your list of trusted organizations, its API keys and access tokens work in your sandboxes as those of the session's organization (the one running the session) do. Some calls still have to move, and not every organization can use the list. Malicious sandbox code can send your data to a trusted organization, so add only those you trust with everything in your sandboxes.